**Exact commands to switch on mock SSO in the Compose stack**

*Self-hosted Claude Managed Agents, stack already up. What do I type?*

Run these in the terminal you keep for `docker compose`, not the one where you set `ANTHROPIC_BASE_URL` and `ANTHROPIC_API_KEY` for the `ant` CLI:

```bash
export COMPOSE_FILE=docker-compose.yml:docker-compose.oidc.yml
docker compose up --build -d
```

That restarts the stack with the release's mock sign-in provider, which supplies the single sign-on that the console needs. Port 8080 must be free. The `export` line holds only for the terminal where you ran it, so run it again in each new terminal you open for `docker compose`. Stick to throwaway data, since the mock provider hands an administrator's token to anyone who reaches it.